**A line in the SSH config seems to have no effect on Windows**

Hana signs in to her game studio's build servers with an SSH certificate, named in her SSH config by the `CertificateFile` setting. In PowerShell, `ssh` logs her in. An SSH session in Claude Desktop on the same Windows PC behaves as if the line weren't there.

Claude Desktop on Windows has a built-in SSH client that it can use in place of Microsoft's OpenSSH client. The built-in client ignores some SSH config settings, and `CertificateFile` is one of them.

Hana should move Desktop onto Microsoft's OpenSSH client. If her copy came from the Microsoft Store, she installs Desktop from the download buttons on the Desktop page. She then runs `ssh -V` in PowerShell, looks for `OpenSSH_for_Windows_` with 9.4 or later, installs or updates the client if needed, and quits and reopens Desktop.